**Q: A colleague told me that typing something as short as "plug earnings" is enough to bring up the model-update skill in anthropics/financial-services. Is she right?**

Yes, "plug earnings" is one of its listed triggers. The description of the model-update skill, which belongs to the earnings-reviewer plugin in Anthropic's anthropics/financial-services repository, names six trigger phrases:

- "update model"
- "plug earnings"
- "refresh estimates"
- "update numbers for [company]"
- "new guidance"
- "revise estimates"

The same description says when the skill is meant to be used: after earnings, after guidance updates, or when the assumptions in a financial model need refreshing.